# Administrator questions about Claude Code 2.1.269 and Claude Tag

These answers cover the Claude Code 2.1.269 release of September 11, 2026, for people who administer Claude Tag (which has admin settings and runs scheduled routines in Slack channels) or support developers on the Claude Code VS Code extension.

**Can a developer remove a managed permission rule from the new VS Code dialog?**
No. The Permission rules dialog that arrived in this release listed rules and let users add or remove them in user, project and local settings. Managed rules stayed read-only, as did session-only rules and rules from startup options.

**Does the same hold for hooks?**
Managed hooks were read-only in the Hooks dialog, along with plugin hooks and session hooks. That dialog was added to the extension's command menu. It let users view hooks and add, edit or remove those in user, project and local settings.

**What protects against a misclick on a GitHub installation in Claude Tag?**
A confirmation dialog was added in admin settings ahead of two actions, Connect all and Disconnect. It was meant to guard against organization-wide changes made by accident.

**Must every scheduled routine run create a new Slack message in the channel?**
Not since this release. Earlier, a Claude Tag routine run always posted a new top-level channel message. The improvement allowed a run to reply in an existing thread. Replying in a thread was introduced as something a run can do.

**Which of these need the VS Code extension?**
The two dialogs for hooks and permission rules do. The confirmation and the thread replies belong to Claude Tag.